The `anthropic-workspace-id` response header is one of the places where Claude Platform shows the `wrkspc_` ID of an organization's default workspace, the workspace that every organization has. The `scope` field of a Developer API key scoped to the default workspace holds the same ID, and the Usage and Cost Analytics API reports that workspace's usage and cost under it. Reports from the legacy Usage and Cost API are the exception: they show `null` as the default workspace's `workspace_id`.